`encrypted_content` and `signature` are two fields of the `compaction` block, the summary that stands in for earlier messages in the Claude API beta Messages API. `encrypted_content` is opaque metadata from prior compaction, given as a string or null. `signature` is an optional signature over the summary, associated with the compact-2026-09-04 beta. Both values are to be sent back verbatim with the block.